An engineer at a podcast studio has her bot entering Zoom meetings from a Linux box. She now needs to know when to ask for the unprocessed audio, and what must be switched on first.

In the pattern from the Zoom plugin's Meeting SDK Linux guide, found in Anthropic's knowledge-work-plugins repository, the bot waits for the `onMeetingStatusChanged` callback to report `MEETING_STATUS_INMEETING`. It then gets the recording controller and starts raw recording, which is what enables raw data access. The start call is made only if the capability check returns `SDKERR_SUCCESS`:

```cpp
if (status == MEETING_STATUS_INMEETING) {
    auto* record_ctrl = meeting_service->GetMeetingRecordingController();
    if (record_ctrl->CanStartRawRecording() == SDKERR_SUCCESS) {
        record_ctrl->StartRawRecording();
    }
}
```

The check follows one of the guide's resilience rules, which is to always call `CanXXX()` before `XXX()`. The audio subscription comes next in the same callback.